**`server.config` holds server settings, not chart values**

`server.config` is where server settings go in the server values file, `cma-server-values.yaml`, of a Kubernetes deployment of self-hosted Claude Managed Agents. Docker Compose deployments use the file `compose.config.yaml` for that purpose. Chart values are a separate category: an upgrade item labeled Kubernetes names one of these, and it is set outside `server.config`.